# Checklist before the first message in a Claude Desktop Code session

Run through these items in the Code tab of Claude Desktop before you send anything in a new session. The environment, project folder, and model are set in the row under the prompt box.

1. **Environment.** Use the environment selector to decide where Claude runs.
2. **Code location.** The control next to the environment selector picks the project folder that Claude works in, with two exceptions. A cloud session has you select repositories in place of a folder. A saved local or SSH environment arrives with its folders defined, and you edit the environment to change them.
3. **Permission mode.** Choose how much autonomy Claude gets. This can be changed later in the session.
4. **Model.** Pick one from the model picker. You can also switch the model during the session.
5. **Task.** Type it and press **Enter** to start.

**If the window looks different.** A new session may place the prompt box in the middle of the window. In that case you choose the folder from the folder menu and choose where Claude runs from the **Runs on** menu, both under the prompt box.

Should **Runs on** be hidden in that centered layout, restore it from the folder menu by switching away from the environment you selected. Selecting **Open a folder** and choosing a folder is the route for running on your computer or in the cloud. For an SSH machine or WSL distribution, go to **Environments > Other machines** and select its name.